To capture a conversation summary from a Claude API stream, read it from the event that opens the content block, because the whole thing is already there. Waiting for incremental `content_block_delta` events yields nothing, as none are sent. The handler should also tolerate `ping` events ahead of the opening `content_block_start` or between it and the closing `content_block_stop`. This event sequence is what streaming looks like for on-demand compaction, in beta under `compact-2026-09-04`.